The Compliance API and the Analytics page in Claude for Government do not include activity that took place in Claude for Government Web, the retired web app. As a result, administrators cannot download the web app's audit events or its usage figures. An agency moving to Claude Desktop that has a legal hold or records request covering the web app contacts its Anthropic representative.